Rafael gave a repository two monthly caps, one for reviews and one for the tool that pushes fixes to pull requests. Checking later, he saw that reviews had stopped with some budget left over, while the fixing tool had gone past its number. He suspects a bug.

Both results match how the products treat a repository's monthly spend limit. Claude Code Review skips paid reviews once too little is left for one, so it can stop with a remainder unspent. PR Steward pauses or stops, but it can spend past the limit first. The two limits are separate, entered by an Owner in the **Code review** and **Steward** fields of the repository's **Edit** dialog under **Organization settings > Claude Ship**. Rafael should budget knowing that the **Steward** amount can be exceeded.